At a music academy, a systems administrator runs the web server behind an ensemble-practice page with an embedded Zoom meeting. Teachers say the grid shows fewer players than expected, and the site is served by nginx.

Without SharedArrayBuffer, the web API for shared memory in JavaScript, gallery view in the Zoom Meeting SDK Web may show fewer participants; the view of up to 25 videos requires it. SharedArrayBuffer in turn requires cross-origin isolation. The Zoom plugin in Anthropic's knowledge-work-plugins repository gives the nginx configuration, with two `add_header` lines inside the `location /` block:

```nginx
server {
    location / {
        add_header Cross-Origin-Opener-Policy "same-origin" always;
        add_header Cross-Origin-Embedder-Policy "require-corp" always;
        # ... other config
    }
}
```

Both lines end in `always`. The plugin's reference says these headers belong on all server responses, and it warns that they may break third-party iframes or content lacking CORS headers.